**When the organization, not the request, blocks a thread**

A correctly formed request with `thread` can still be refused because of how the organization is configured. The Claude API doesn't support message threads (beta, header `message-threads-2026-08-12`) under two settings. The cause lies outside the request body, so the workable path is to omit `thread` and send the whole conversation. The two settings are having HIPAA readiness enabled and having Inference hooks turned on.